**Q: I assumed the export prompt for Claude's memory import has to be sent word for word or the import breaks. Is that right? Also, can I keep a copy of what comes out?**

You're free to edit it. The prompt Anthropic recommends for exporting memory from another AI service can be customized to exclude sensitive information before you import anything into Claude. For example, you could remove the line asking for personal details such as family and location.

As for a copy: if your current service supports generating files, ask it to export your memory as a Markdown file as well, and keep that for your records. The import itself, available on the web and Claude Desktop, works by pasting the exported text into a text box.